# Design note: who pays for a mod's model calls, and how caching helps

**Context.** Our Claude Code mod makes two kinds of model request through the JavaScript mods API. One labels short reports against a long, fixed rule set with `$.model.complete`, which sends a prompt on its own. The other asks for a recap with `$.model.fork({ prompt })`, which appends a prompt to the current conversation.

**Billing.** The two methods authenticate with the credentials of the running session. Whoever runs the mod is billed, on their plan, their API key, or their cloud provider account, so we want to limit repeated input.

**Recap calls.** A fork carries the whole conversation, but it repeats the conversation's most recent request. The Claude API therefore serves most of it from the prompt cache, provided the conversation is still cached at that moment.

**Labeling calls.** `$.model.complete` supports the Claude API's prompt caching, and here the mod sets the boundary. The API caches a request's opening portion, the prefix, up to a cache breakpoint. All our labeling calls begin with the same rules, so the breakpoint goes where the rules end. Subsequent calls read the rules from the cache and don't pay the full input price for that content. The same approach suits any long static opening, such as reference material.

**Lifetime.** An entry written by a `$.model.complete` call survives for five minutes after its last use. We can't lengthen that from code, because the time to live (TTL) is taken from the user's Claude Code settings and not from the call. Users who label reports less often can set `subagentPromptCacheTtl` to `1h` for a one-hour TTL, and our setup notes will mention that setting.